**Raw counts in scvi-tools data preparation**

Anthropic's Bio-Research plugin, in the GitHub repository anthropics/knowledge-work-plugins, contains an scvi-tools skill whose data preparation reference explains how to ready AnnData objects for scvi-tools models. An AnnData object, named `adata` in the code, holds the data matrix in `adata.X`, cell metadata in `adata.obs` and gene metadata in `adata.var`. The reference sets three key requirements: raw counts that have not been normalized, highly variable gene selection, and a proper `setup_anndata()` call. The first requirement governs the opening steps.

Because scvi-tools needs integer counts, preparation begins with loading the file and inspecting the matrix:

```python
import scanpy as sc
import scvi
import numpy as np

adata = sc.read_h5ad("data.h5ad")

print(f"Shape: {adata.shape}")
print(f"X dtype: {adata.X.dtype}")
print(f"X contains integers: {np.allclose(adata.X.data, adata.X.data.astype(int))}")
print(f"X min: {adata.X.min()}, max: {adata.X.max()}")
```

The `np.allclose` line compares the values with their integer versions, and the other lines report shape, dtype, minimum and maximum.

When `adata.X` appears normalized, the raw counts have to be found elsewhere in the object. The reference names two places. If `adata.raw` exists, `adata = adata.raw.to_adata()` switches to it. If `adata.layers` has a layer called `counts`, that layer is specified later in `setup_anndata`.

Once raw counts are in hand, they need protecting. The reference marks this rule as critical: "Always preserve raw counts before any normalization." One line does it:

```python
adata.layers["counts"] = adata.X.copy()
```

From that point the data can be normalized for other purposes, such as selecting highly variable genes, while scvi reads the counts layer.